The initiating-coverage skill in Anthropic's anthropics/financial-services repository tells Claude to use its full token budget on Task 5, Report Assembly. It lists stand-in phrases that must never appear: "This section would include...", "Charts would be inserted here..." and "See financial model for details...". In each case Claude is to write the actual section, insert the actual charts, or extract and include the details. Skipping sections because of length and abbreviating to conserve tokens are also forbidden. The stated aim is a report indistinguishable from JPMorgan/Goldman Sachs research.